A chief executive has five minutes before a meeting and wants to know who threatens his company's experimental drug. In the competitive map written by the asset-comps skill, part of Anthropic's anthropics/life-sciences repository on GitHub, he would read the Bottom line, which comes first. It is one or two short paragraphs totalling about 150 words.

Those paragraphs cover five things: where the subject asset (the drug being assessed) sits in the landscape; the two or three most direct threats and why; who reaches the market first, and when; which patients remain open; and what would change this picture. Every statement rests on evidence given further down in the map, so he can check any claim later. The template is explicit that this is "a reading of the evidence" and that it "isn't a recommendation to invest, license or prescribe."